Someone looking for Anthropic's PHP library for the Claude API will meet two identifiers, one for reading the code and one for installing it. The source code of the Anthropic SDK for PHP lives in the repository named `anthropics/anthropic-sdk-php`. On Packagist, the registry of PHP packages, the same SDK is published as `anthropic-ai/sdk`. A Composer dependency therefore names `anthropic-ai/sdk`, with the vendor prefix `anthropic-ai`, while the repository owner is spelled `anthropics`.